**Blocking alone doesn't hide the output**

Grace wrote a check that rejects any script result containing a deploy token. It fires as planned, yet Claude mentions the token in its next reply.

Her check is a `PostToolUse` hook matching `REPL`, the tool that runs the JavaScript Claude writes in Claude Code's experimental Code Mode. It prints `"decision": "block"` and nothing more. Without a redacted copy, Claude still reads the original output.

The hook has to return a changed copy of `tool_response` as `updatedToolOutput` even when it blocks. Grace prints this redacted copy in the same JSON as `"decision": "block"`:

```json
{
  "hookSpecificOutput": {
    "hookEventName": "PostToolUse",
    "updatedToolOutput": {
      "code": "(await $`cat notes.txt`.text())",
      "result": "deploy token: REDACTED",
      "stdout": "",
      "stderr": "",
      "toolsUsed": ["Bash"]
    }
  }
}
```

She leaves `code`, `stdout`, and `stderr` as strings, because breaking that shape can also expose the unredacted text.